An hour into long editing sessions, a publisher's writing assistant stops following the house procedure that it loaded at the start. The logs show no error. Mei, who runs the tool, notices that the trouble begins once old messages are summarized to free space.

The procedure was delivered through Agent Skills as `SKILL.md` instructions, and the agent's context compaction removed it. An agent that truncates or summarizes older messages when the context window fills up should exempt skill content from pruning, because skill instructions are durable behavioral guidance. Losing them mid-conversation silently degrades performance with no visible error: the model continues operating, but without the specialized instructions that the skill provided.

Mei changes the compaction step so that activated skill content is skipped and stays in context for the duration of the session.